Before writing any code for a travel-itinerary builder, a developer wants to try Claude from her terminal through her company's Google Cloud project. She ran `ant auth login` out of habit.

That command doesn't apply to Claude Models on Google Cloud (Anthropic managed), the Claude API that Anthropic operates behind Google credentials. With the `ant` command-line tool (latest release, 1.43.0 or later), she signs in through Google and then identifies her project and workspace:

```bash
gcloud auth application-default login
export ANTHROPIC_GOOGLE_CLOUD_PROJECT=itinerary-dev
export ANTHROPIC_GOOGLE_CLOUD_WORKSPACE_ID=wrkspc_...
```

Flags are the alternative to variables: `--google-cloud-project` carries the project ID and `--google-cloud-workspace-id` carries the workspace ID. The Google identity that she signs in with needs the `roles/claude.user` role on the project.